A 403 Forbidden from `GET /v1/compliance/organizations/{org_uuid}/settings` is what a Compliance Access Key receives when it is missing the permission to read an organization's enforced settings. Check the scopes on the key that sent the request. To use this part of the Compliance API, the effective organization settings endpoint, the key has to hold the scope named `read:compliance_org_data`.